**My Claude API response has a block whose id begins with `srvtoolu_`. What is that?**

That's a `server_tool_use` block. It shows up in Claude's response when a tool executed on Anthropic's side, such as web search, is called. The `srvtoolu_` prefix on the `id` sets it apart from calls to client tools, which are the tools your own code runs. A web search call looks like this:

```json
{
  "type": "server_tool_use",
  "id": "srvtoolu_01A2B3C4D5E6F7G8H9",
  "name": "web_search",
  "input": { "query": "latest quantum computing breakthroughs" }
}
```

Here `name` identifies the server tool Claude called, and `input` holds the arguments, in this case the search query.